# For the customer's AWS administrator: creating a KMS key for a vendor's EFS setup

Your vendor runs its product on Claude Platform with Enterprise Frontier Safeguards (EFS) and has sent you a file named `customer-key-setup.md`. It asks you to make a new key in your own cloud account. The vendor will register that key with Anthropic, which uses it to encrypt certain data at rest. The file also covers Google Cloud KMS and Azure Key Vault, but these steps are for AWS KMS.

1. Open Anthropic's guide at https://platform.claude.com/docs/en/manage-claude/cmek-aws-kms.
2. Pass over anything headed "In Claude" and anything about the Claude Console. The vendor takes care of those parts.
3. Leave out any restriction of the key to specific workspaces.
4. In the key policy, swap the guide's `StringEquals` block for the one below, using the organization ID and user profile ID that the vendor filled in:

```json
"StringEquals": {
  "kms:EncryptionContext:anthropic:org_uuid": ["<ORGANIZATION_UUID>"],
  "kms:EncryptionContext:anthropic:user_profile_id": ["<USER_PROFILE_ID>"]
}
```

5. Send the key's ARN to the destination that the vendor named.

When the guide says to contact Anthropic, your contact is the vendor.

Send the ARN by itself, with no extra characters. A vendor that registers keys through the Admin API should accept only letters, digits, `:`, `/`, `.`, `-` and `_` in what you return. The reason is the `ant` CLI: it takes a value such as `@.env` to be a file name and sends the contents of that file.